"Where is the switch, and can we undo it?" asks the owner of a chat assistant for florists. Every shop's requests now carry the shop's own credential, and she wants the company's shared account to lose its power to charge shops.

In Linked billing (Claude Platform OAuth, a Beta Service), that power is operator-only authentication: by default, the operator service account can bill a linked customer without the customer's OAuth access token. To turn it off:

1. In the Claude Console, open the app and go to its **Client authentication** tab.
2. Find the operator service account and turn on **Disable operator-only tokenless authentication** beneath it.
3. Confirm in the dialog box.

The API calls this setting `disable_operator_only_auth`. It is reversible: turning the same setting off restores the default. Before switching, she should confirm that a refresh token is stored for every shop and that requests with their access tokens work.